**BoldTrail BackOffice: an introduction**

BoldTrail BackOffice is one of the plugins listed in the Claude marketplace on claude.com. Its listing presents it as a way to simplify real estate transactions and automate back-office tasks, and describes it as "built for faster, smarter workflow."

The listing names three uses for the plugin. It tracks real estate transactions, it sends documents for e-signature (electronic signing), and it keeps checklists and commissions moving. All three run through the connected BoldTrail BackOffice integration.

A plugin listing of this kind shows the tools that the plugin offers, each identified by a name written in lowercase with underscores. One group of BoldTrail BackOffice tools deals with creating and deleting records, and the names fall into four kinds of record.

For transactions, the listed tools include `create_transaction`, `create_incoming_transaction` and `delete_transaction`. Two of these are creation tools, with a separate one named for incoming transactions. Buyer offers have a matched pair, `create_buyer_offer` and `delete_buyer_offer`. Contacts are paired the same way, with `create_contact` and `delete_contact`. For users, the listing shows `create_user`.

These record tools relate most directly to the first of the three stated uses, since tracking real estate transactions concerns the transactions, offers and contacts that the tool names refer to.